**Q: My understanding is that the fix skills in the UI5 Modernization plugin use the UI5 linter to check their results, not just to find problems. Correct?**

Correct. Each skill uses the UI5 linter for both detection and verification, so the same tool that finds an issue is also used to check the fix. The UI5 Modernization plugin, a toolkit for modernizing SAPUI5 and OpenUI5 applications, includes 19 of these specialized fix skills, and they target specific UI5 linter rule categories. Those categories include global namespace elimination, deprecated control replacement, module dependency resolution, manifest and component modernization, CSP (Content Security Policy) compliance and bootstrap parameter updates, among others.